**We switch Claude models mid-conversation. I assume I should delete the previous model's thinking blocks so I'm not charged for useless tokens?**

Leave them in and send them. The Claude API sorts this out itself: any thinking block that the current model can't read is dropped, and you pay nothing for the dropped blocks. Deleting them on your side therefore saves no money on unreadable blocks, and it has a cost, because stripping them yourself also forfeits a fallback credit. The rule after a model switch matches the usual one. Keep each earlier response's `content` in `messages` as one unchanged assistant message, including the thinking blocks that the other model wrote.